**Q: I marked a custom tool `always_ask`, and MCP says `destructiveHint` defaults to true, so I skipped it. Why might my `canUseTool` callback not get those calls?**

Leaving it unset is the problem. The `destructiveHint` annotation means the tool may perform destructive updates, and the MCP specification's default is indeed `true`. However, Claude Code treats an unset `destructiveHint` as `false` when it handles `always_ask` calls. In that case the auto mode classifier can approve the tool's calls in place of your `canUseTool` callback.

In the TypeScript Agent SDK, set `destructiveHint: true` explicitly on every tool you mark `always_ask`. It belongs in the annotations inside the fifth argument of `tool()`:

```typescript
{ annotations: { destructiveHint: true } }
```